# Onboarding letter: handling "make it faster" tickets for our Claude API services

Welcome to the platform team. You will get many tickets that ask for speed, and this is how I sort them.

Start by locating the wait. A long prompt read repeatedly, a loop with many calls, slow tools, lengthy output, heavy thinking and a handful of slow outliers each lead to different levers on the Claude API. No lever is universal, so note when the one you pick would gain nothing or needs care.

Next, ask who is waiting. Our catalog re-indexing has no one watching and no pressing finish time, so I route such tickets to the `cost-optimize` workflow and Batch Processing.

A job with a real finish time is a different case. The translation run that must end before a launch can process independent tasks concurrently, and from then on rate limits set the ceiling. It can also carry several items per request, but the model then reads different input, so the eval has to confirm quality.

Tickets about our agents often come down to the number of model calls in the loop. You have four tools for that:

- Prefetch what the application already knows, accepting that the first visible output may come later.
- Return more per call, remembering that bigger pages add input tokens.
- Move steps out of the model and into code.
- Use programmatic tool calling.

Finally, people often want to cut a long prompt right away. Put prompt caching in place first. After that, reduce input tokens by trimming what the task doesn't use or deferring it.